A developer who turns on thinking in a Claude API application has four things to account for: context space, the output allowance, cost, and rate limits. One kind of token touches all four. It takes room under the context window limit, comes out of the `max_tokens` parameter, is charged as output, and adds to rate limit usage. These are the thinking tokens that Claude generates during the turn.